The address `api.pagespool.com` is where a component called Pagespool for Broken Links connects. That component is one of two packaged together in a Claude marketplace plugin, the other being `broken-link-checker`. The plugin that contains this pair is Broken Link Checker, which looks for broken links and missing images on a website or on one page.